Cleanup that is supposed to happen when a Claude Code session finishes needs a hook to trigger it. If that logic never runs, the common cause is that no hook has been configured for the end of the session. The fix is to open `settings.json` and add a hook for the event named `SessionEnd`.